Contacting the account team is how a Claude Enterprise organization switches off tagging of projects with cost codes. An organization that simply doesn't plan to use it will see nothing change as long as no Owner creates a tag, even though the feature is enabled automatically for eligible organizations. The feature in question is project tags, currently in beta on Claude Enterprise plans.